**Reference card: limits and dates for `project_ids[]`**

`project_ids[]` narrows the Compliance API remote session list to chosen projects in the new projects experience. The endpoint serves Claude Enterprise organizations and needs the `read:compliance_user_data` scope.

```bash
curl --fail-with-body -sS -G \
  "https://api.anthropic.com/v1/compliance/apps/sessions/remote" \
  -H "x-api-key: $ANTHROPIC_COMPLIANCE_ACCESS_KEY" \
  -H "anthropic-version: 2026-10-21" \
  --data-urlencode "organization_ids[]=91012d09-e48b-438e-a489-1bebfd8fa6f9" \
  --data-urlencode "project_ids[]=chan_01Hq7ZkXw3Tn5vB8mRc2LdPy"
```

**Request rules** (a violation returns 400)

| Rule | Value |
| --- | --- |
| Project IDs per request | 1–10 |
| Accepted projects | `is_coordinated` is `true` (see List projects) |
| Combined size | Up to 5,000 sessions |
| Organizations covered | Exactly one; with a key that reads several, send only the project's `organization_uuid` in `organization_ids[]` |
| `user_ids[]` | Not allowed alongside the filter |

**Dates**

- *November 13, 2026:* sessions that started earlier can be absent, filtered or not.
- *November 24, 2026:* scheduled task runs with their own session can be returned by the filter if they started on or after this date.
- *When the Compliance API began covering these projects for your organization:* earlier sessions are absent from the unfiltered list, so request them with the filter.

**Scheduled tasks and moved sessions**

Runs that happen in the project conversation or in a thread are returned by the filter. Claude Code scheduled task runs with their own session are left out of the unfiltered list. Most sessions moved in from a classic project appear under the filter. Moved sessions and standalone runs retain their original `product_surface`, for example `cowork_remote`, or `null` for a Claude Code scheduled task run, so discarding entries that aren't `claude_projects` would drop them.